**The three places a file can be during Claude code execution**

Claude's code execution tool runs Bash commands and file edits in a sandboxed container. On the Claude API, a file involved in that work sits in one of three places, and each has its own rules.

*Inside the container.* A script that writes `/tmp/sales.png` has created a file, but the API response won't carry it. The file simply stays where it was written. It isn't lost: a later request that reuses the same container can ask Claude to copy it out.

*In the output directory.* For every `bash_code_execution` call, the platform creates a fresh, empty directory and exposes its path as `$OUTPUT_DIR`. Once the command finishes, whatever sits at that directory's top level is captured, and each file appears as a `file_id` entry in the result's `content` list. A file nested one level down, such as `$OUTPUT_DIR/charts/sales.png`, is not at the top level and isn't returned.

*In the Files API.* Captured files are downloaded by `file_id`. On the Claude API, supported image, video and audio outputs arrive carrying C2PA Content Credentials, a signed manifest in the file's metadata. Supported formats include PNG, JPEG, GIF, WebP, TIFF, HEIC, AVIF, SVG, MP4, MOV, MP3, WAV, FLAC and M4A. Text files, PDFs and office documents aren't supported formats for signing and go unsigned.

Signing needs no change to requests or response handling. The downloaded `sales.png` looks identical to the container's copy, but the manifest makes it a few kilobytes larger and changes its checksum.

Files travelling in the other direction are left alone. Anything a developer uploads through the Files API is stored as-is, together with any Content Credentials it already had.